# How to run and read the Task 4 quality check

Step 6 of Task 4 (Chart Generation) in the initiating-coverage skill is called Quality Check. The skill belongs to the equity-research plugin in Anthropic's financial-services repository, and the step runs a Python function named `verify_charts()` on the chart files made for an equity research report.

1. **Run the function where the charts were saved.** It looks in the current directory.

2. **Read the mandatory check.** For each of the four mandatory PNG files, the function prints the file's size if it exists or a `MISSING` line if it does not.

3. **Read the count.** Every file whose name starts with `chart_` and ends in `.png` is counted against a target of 25–35.

4. **Read the size check.** A 300 DPI chart should be larger than 50 KB. Only the first 5 chart files are sampled, and any under 50 KB trigger a warning that files may be low resolution.

```python
chart_files = [f for f in os.listdir('.') if f.startswith('chart_') and f.endswith('.png')]

small_files = []
for chart in chart_files[:5]:  # Sample first 5
    size = os.path.getsize(chart) / 1024
    if size < 50:
        small_files.append(chart)
```

5. **Read the verdict.** It depends on two conditions only:

```python
if all_mandatory_present and 25 <= len(chart_files) <= 35:
    print("✓ VERIFICATION PASSED - Ready for Task 5")
else:
    print("✗ VERIFICATION FAILED - Review missing charts")
```

A pass needs all four mandatory charts and a total between 25 and 35. The `small_files` list is absent from that condition, so a low-resolution warning can appear in a run that still passes. Files beyond the first five are never tested against the 50 KB threshold.